**`description` in a Claude Code permission request**

`description` is a field of `notifications/claude/channel/permission_request`, the notification Claude Code sends to a channel's MCP server to relay a tool approval. It is a human-readable summary of what the specific tool call does, never the command itself. For a Bash call it holds Claude's description of the command. When the model gives none, the field is the constant `Run shell command`, which carries no command detail. Render `input_preview`, the field with the tool's arguments, when there is room. Channels are in research preview.